The managed settings file lets administrators configure Claude Code's OpenTelemetry export for all users. The variables go in its `env` block as string values. This example enables telemetry, selects the `otlp` exporter for both metrics and logs, and sends data over gRPC to a collector with a bearer token for authentication.

```json
{
  "env": {
    "CLAUDE_CODE_ENABLE_TELEMETRY": "1",
    "OTEL_METRICS_EXPORTER": "otlp",
    "OTEL_LOGS_EXPORTER": "otlp",
    "OTEL_EXPORTER_OTLP_PROTOCOL": "grpc",
    "OTEL_EXPORTER_OTLP_ENDPOINT": "https://collector.example.com:4317",
    "OTEL_EXPORTER_OTLP_HEADERS": "Authorization=Bearer example-token"
  }
}
```